**`client.beta.organization.external_keys` (Anthropic Python SDK, beta)**

`client.beta.organization.external_keys` manages an organization's external keys. `create(**params)` sends POST /v1/organizations/external_keys. `retrieve(external_key_id)` sends GET /v1/organizations/external_keys/{external_key_id}, and `update(external_key_id, **params)` sends POST to that per-key path. All three return a `BetaExternalKey`. `list(**params)` sends GET /v1/organizations/external_keys and returns `SyncPageCursor[BetaExternalKey]`. The resource is in the SDK's `beta` namespace.

```python
# client is an Anthropic Python SDK client; params holds the request parameters
key = client.beta.organization.external_keys.create(**params)
key = client.beta.organization.external_keys.retrieve(external_key_id)
key = client.beta.organization.external_keys.update(external_key_id, **params)
page = client.beta.organization.external_keys.list(**params)
```